Suppose the design doc for a feature lives in Google Drive, the ticket is in Jira, relevant data sits in Slack, and your team also has its own custom tooling. Claude Code can read the doc, update the ticket, pull the Slack data and use that tooling. What makes these connections possible is an open standard for linking AI tools with external data sources, called the Model Context Protocol, or MCP.